**Guarding a Test File: The Security Layer of the Long-Horizon Coding Agent Demo**

Anthropic's archived GitHub repository `riv2025-long-horizon-coding-agent-demo`, built for the AWS re:Invent 2025 demo, contains an autonomous agent that builds full-stack applications from GitHub issues. Its core agent loop and tool invocation come from the Python package `claude-agent-sdk` (>=0.1.6), and the project's hooks are registered with that SDK. The SDK in turn requires the Claude Code CLI, which the Dockerfile supplies by installing the npm package `@anthropic-ai/claude-code` globally.

The hooks themselves live in `src/security.py`. The script `claude_code.py` depends on that module for three of them: `bash_security_hook`, `universal_path_security_hook` and `track_read_hook`. The security module gets its rules from `src/config.py`, including `ALLOWED_BASH_COMMANDS` and the `BLOCKED_*_PATTERNS` constants. Beyond security, `claude_code.py` relies on `src/config.py` for all constants, on `src/token_tracker.py` for `TokenTracker`, on `src/logging_utils.py` for `LoggingManager` and on `src/session_manager.py` for `get_project_prompts_dir`.

One rule concerns the file `tests.json`. Any bash command that touches it through `sed`, `awk`, `jq`, `python3`, redirection or similar means is blocked. The block is deliberate: the agent has to change the file with the Edit tool, backed by screenshot verification. A developer who is debugging test failures and wonders why the agent cannot "just fix" the JSON is seeing this rule at work.

The repository's `ONBOARDING.md` guide attaches a warning to the SDK that carries these hooks. It calls the `claude-agent-sdk` version the most likely to cause breaking changes, since the package is "still early-stage software", and tells developers to check for breaking API changes before upgrading.